**Who issued your embeddings key?**

Setup steps for the Atlas Embedding and Reranking API assume a model API key, the kind created under **AI Model APIs** in MongoDB Atlas. A developer who got a key from the Voyage AI platform has a different kind of credential, even though both relate to Voyage AI models. MongoDB documents how to move such an application over, at `https://www.mongodb.com/docs/voyageai/tutorials/migrate-to-atlas/`. That page is the migration guide for the Atlas Embedding and Reranking API.